**Q: We have a couple of idle claude.ai projects, and they're absent from my report grouped by project and tag. I expected zero rows for them. Also, why do some rows have one `null` and others two?**

Both behaviors are normal. In a Usage and Cost Analytics API report grouped by project and project tag (beta, Claude Enterprise only), a row exists only for a project-and-value combination that has usage or cost. A project with neither in the period gets no row.

The `null` pattern tells you what's missing. A row with a project ID and a `null` tag value is usage from a project that had no value for that tag. A row with `null` for both is usage outside any project, which has neither a project nor a project tag value.